Web tasks in Claude consume more usage than regular chats. This holds for both browsers that a Team or Enterprise organization can turn on: the built-in browser, which runs in the side panel of the Claude desktop app, and Claude in Chrome, the extension that works on the page a user already has open in Chrome.